**Claude Desktop and local files**

Claude Desktop, the Claude desktop app, lets Claude work directly with local files. When a user points Claude at a folder, it can read everything inside, including PDFs, Word docs, spreadsheets, and scans. For a Claude Cowork task such as preparing for a compliance audit, this means a single audit folder holding several file formats can be handed over as it stands.